The restricted-change checks in the Claude Tag API leave two kinds of request alone. They don't prevent deleting a Bundle's credential or domain entry, and they don't apply to reads. An organization that uses a customer-managed encryption key (CMEK) is the exception to watch: it can get a `403` on such a delete, and it can get a `403` with no `error_code` on any request, reads included. The API is in beta for Claude Enterprise organizations only.